A birdwatching app has accumulated 340,000 free-text sighting notes, and its developer wants Claude to pull the species and habitat out of each one. Her first idea is a single enormous submission.

The Message Batches API on Claude Platform, which runs Messages API requests asynchronously at 50% of standard prices, is the right tool, but one batch cannot hold this job. A batch is limited to 100,000 requests or 256 MB.

By count alone, 340,000 notes at one request each need at least four batches, for example three of 100,000 and one of 40,000. The 256 MB figure deserves its own check: when requests carry long prompts or images, a batch can reach the size limit with far fewer than 100,000 requests in it. Her splitting code should therefore track both numbers and begin a new batch before either is exceeded.